Priya is building search over a bakery chain's training guide. She has already split the guide into pieces, and her draft code loops through them, converting one piece into numbers at a time.

Those numbers are embeddings, and generating them is step 2 of the retrieval-augmented generation (RAG) implementation in the Claude Academy course "Building with the Claude API". The course creates embeddings for all chunks at once, in one line of Python:

```python
embeddings = generate_embedding(chunks)
```

`generate_embedding` is the course's own helper function. It was updated to accept either a single string or a list of strings, which makes batch processing more efficient. With a helper that works this way, Priya passes the whole `chunks` list instead of looping, and later passes a single string when she embeds a user's question.